A real estate agent likes that his AI assistant remembers things from one day to the next. After it processed a suspicious message last week, he closed that conversation and now asks whether starting a fresh one ends the matter. Anthropic's guide "Zero Trust for AI Agents" indicates that it may not, under the heading of memory and context poisoning. Agents that persist context across sessions can have that memory corrupted, causing future reasoning to become biased, unsafe or actively aiding data exfiltration. The guide says malicious instructions implanted in assistant memory can compromise current and all future sessions. In that case the agent continues serving attacker goals long after the initial injection.